Memory in Claude Cowork can be set up in either of two ways. One is to write a global instructions block, and the other is to create a project for a stream of work that is already under way. As a starting exercise, the Claude Academy course "Introduction to Claude Cowork" suggests a global instructions block of five sentences. That length is the course's suggestion for a first attempt.